# Review notes: three habits in a Claude Code session

A team lead read through a developer's Claude Code sessions from one week and left comments on the prompts.

**Prompt: the full text of a Linear ticket, pasted in, followed by "fix this"**

> The pasting can go. Claude Code connects to Linear, GitHub, Jira or another tracker through an MCP connector, which wires Claude into the tool over the open MCP standard. The setup is a single `.mcp.json` file at the project root. Of all the connectors, the issue tracker gives the most leverage, so add it first. Ask "set up an MCP connector for Linear in this repo" and Claude writes the config. Afterward you can ask which top-priority issue is assigned to you and tell Claude to fix it without leaving the conversation.

**Prompt, on three separate days: "summarize what I worked on today from git log, format it for standup"**

> This should have become a skill, meaning a reusable prompt run as a slash command, on the second day. The rule of thumb is that the second typing of a multi-step prompt is the time to create one. The least effort is to let Claude build it: "make me a /standup skill that summarizes what I worked on today from git log". From then on, type `/standup`.

**Prompts: a long series of requests, each moving one file to the new client**

> Describe a big refactor all at once. Claude can then parallelize it with subagents, the specialized agents it spins up for large jobs. One message covers it: "update every API call in src/ to use the new client".